Google Cloud setup steps for platforms: the instructions meant for a company that offers Enterprise Frontier Safeguards (EFS) to its own customers. They take the place of the standard EFS setup for Google Cloud's Agent Platform. EFS is a beta feature under which Cloud Storage buckets in a Google Cloud project hold encrypted copies of the prompts and responses that it covers.